Platform administrator Rafael is drafting a command policy for Claude Code and assumes the most specific entry will win whenever two entries overlap. Claude Code's permission rules do not work that way.

There are three kinds. An allow rule lets Claude Code use the specified tool with no manual approval. An ask rule prompts for confirmation when Claude tries to use the tool. A deny rule prevents its use.

Claude Code checks them in a fixed sequence: deny first, then ask, then allow. Whichever rule matches first in that sequence decides the outcome, and how narrow or broad a rule is has no effect on the order. Rafael should review his overlapping entries by kind, since any matching deny beats both ask and allow, and any matching ask beats allow.